An operator running a self-hosted environment for Claude Managed Agents (beta) may need to end one claimed work item. Doing so takes two identifiers, `environment_id` and `work_id`, placed in a `POST` to `/v1/environments/{environment_id}/work/{work_id}/stop` with the key sent in `x-api-key`. This is the StopWork operation, which the Python and TypeScript SDKs provide as `client.beta.environments.work.stop`.